**"Claude couldn't clone a repository for this session" in Slack. Retry or escalate?**

Retry first, and escalate if it repeats. This Claude Tag message means the clone failed when the session started. A one-off failure is transient, for example a GitHub rate limit, so wait a few minutes and mention Claude in the same thread to try again.

If the same repository fails every time, the usual cause is that it isn't granted for that Slack channel, or that the connection it depends on needs to be reconnected. Take that to your admin, meaning the person who manages your organization's Claude account at claude.ai, who is often not your Slack administrator.